Anthropic's webinar "Configuring Claude: Guidance for Enterprise Admins" names the settings that it says matter most when a Claude Enterprise org is first set up. They are SSO and SCIM; roles and permissions; connectors, skills and plugins; model defaults and data settings; and the per-product settings for the Claude app, Cowork and Claude Code. The Anthropic Customer Success team walks through these areas hands-on, mostly by demo.